"Present at the next team all-hands" gives an employee a definite step to take, whereas "Improve communication" is vague. A reviewer writing development guidance should aim for the first kind, which is actionable. This pairing illustrates the advice on actionable development offered by `performance-review`, a skill for structuring reviews in the human-resources plugin that Anthropic publishes on GitHub.